**`budget_reached` in Claude Managed Agents**

`budget_reached` is the stop reason a Claude Managed Agents session reports when it hits its budget, the per-session spend cap. The session goes `idle` with:

```
stop_reason: budget_reached
```

Its history and sandbox are kept. To resume, raise the budget or remove it by setting it to `null`, bearing in mind that removal is one-way. In a multiagent session, all threads share the one cap. Deployments copy their budget onto each run.